Telling apart what a person typed from what a skill supplied is not something a local session transcript does in Anthropic's Compliance API. For sessions on users' machines, skill material shows up on the condition that the client sent it as message content, and nothing sets it apart from the rest of the user text. For remote sessions, those running in the cloud, the transcript includes skill content.